**Why chats don't appear on a second computer**

Jonas, a civil engineer, borrows a workstation at a site office, opens Claude, and finds none of last week's conversations. His firm uses Claude Desktop on 3P, the desktop app connected to the firm's own cloud provider.

In this setup, history is stored on the device and doesn't follow a user to another computer. His chats are still on his usual laptop. Except for SSH remote sessions and any export or copy that was made, history exists only on that device, so anything Jonas deletes can't be recovered.

Before he changes devices for good, he should talk to IT. If his admin has turned on session export, it can save his Claude Desktop data to an unencrypted zip file.